`unset ANTHROPIC_API_KEY` removes a shell value that would otherwise override the key configured for self-hosted Claude Managed Agents. Docker Compose uses the shell's `ANTHROPIC_API_KEY` when one is set, in place of the value in `.env`. After correcting a rejected Claude API key in `.env`, clear the shell variable and then bring the stack up in the terminal used for Compose:

```bash
unset ANTHROPIC_API_KEY
docker compose up -d
```